**Making a migration resumable**

A large migration can be resumed when its progress is read from disk on every pass. Anthropic's July 2026 guide to code migrations with Claude Code gets this property from a batch script: if a translated file exists, that file counts as done, and whatever remains is cut into batches and handed to implementer agents. Rebuilding the list this way each time makes the run "resumable by construction." This arrangement is the mechanical work queue recommended for step 3, the translation step.